Assembling the strategic and financial buyers for a company into one set, which the Claude marketplace listing calls a "universe", is among the tasks of the Investment Banking plugin for Claude. A B2B SaaS company serves as the sample case, in the prompt "Build a universe of strategic and financial buyers for a B2B SaaS company". This use goes by the name Buyer List.